The connector pre-submission checklist sets out the review criteria for MCP servers in the Claude directory, covering tool design, server behavior and what a submission includes. Those criteria bind every server in the directory. A server labeled Community, the default after Anthropic's automatic policy scan, must meet them, and so must a server labeled Verified. For example, a tool name longer than 64 characters breaks the criteria under either label.